**Clamp, then scale: coordinate conversion in Python**

Coordinate conversion turns a point that Claude returned for a downscaled image into a point on the original sent to the Claude API. It has two steps in a fixed order. First, x and y are clamped to the resized width and height. Second, each value is multiplied by the original dimension and divided by the resized one.

```python
x = min(x, resized_width)
y = min(y, resized_height)
x_original = x * original_width / resized_width
y_original = y * original_height / resized_height
```

The resized size is the one before padding, calculated with the called model's limits.